**Helm versions and `v1alpha1` on GKE for Managed Agents 0.20.0**

Helm 3, or Helm 4.1.1 or later, is the tool to use for self-hosted Claude Managed Agents 0.20.0 on Google Kubernetes Engine (GKE) 1.36.3-gke.1767000 or later. The sandbox chart can refuse Helm 4.0.0 through 4.1.0. Also check whether your GKE cluster or sandbox chart still uses `v1alpha1` and hasn't moved to `v1beta1`. If so, hold cluster upgrades, which can break sandboxes, and rehearse the steps for your GKE version.